As long as any session references a Claude Managed Agents environment, that environment cannot be deleted. A Ruby script that tears down a development setup therefore deals with two kinds of object and two beta methods. Getting rid of a session is the job of `client.beta.sessions.delete`, and an environment with no referencing sessions can go through `client.beta.environments.delete`.

```ruby
client.beta.sessions.delete(session.id)
client.beta.environments.delete(environment.id) # needs no sessions referencing it
```